**When did this preference change, and what was it before?**

An agent starts following a formatting rule that nobody remembers setting. If the rule lives in a Claude Managed Agents memory store (beta), the change can be traced, because every mutation to a memory generates an immutable record. Those records show who made the change and at what time, and a developer can open a prior snapshot or restore from it. They are called memory versions, and their IDs look like `memver_...`.